**Q: Whichever button I press in Claude's sign-up dialog for our connector, I end up in an identical flow. I was about to rewrite our idp_hint handling. Right move?**

Rule out two other causes first. When **Continue with Claude** and **Use a different login** behave alike (Signing in with Claude, in beta), check in this order:

1. The browser is logged in to your product, so your server might skip to your permission screen for both options. Log out and try again.
2. Your authorization URL has its own `idp_hint` value, in which case Claude doesn't add `idp_hint=claude`. Tell Anthropic support that your URL has its own value.
3. Your server doesn't read the parameter. Check the code that handles `idp_hint`.